**Q: Sorbet passed on my new example script for the `anthropic` gem, which uses `T.must`. A clean type check means it's safe to ship, right?**

No. In the Anthropic Ruby SDK (anthropic-sdk-ruby), Sorbet's `T.*` helpers belong only in `rbi/`, because the `anthropic` gem doesn't load `sorbet-runtime`. A call to `T.must`, `T.cast`, `T.let` or `T.unsafe` in `lib/`, `examples/` or `test/` type-checks fine and then raises `NameError` when the code actually runs. The repository's CLAUDE.md contributor guide states this rule directly, so the passing check tells you nothing about this failure. Remove the `T.must` call from the example.